**Stopping Claude Desktop from keeping computers awake**

An organization may want Claude never to hold a computer awake while still leaving scheduled tasks enabled. In third-party (3P) deployments of Claude Desktop, one key has covered this since v2.7032.0, released on 2026-09-22. It also takes the keep-awake switches out of view, so users no longer see them in the Code tab, on the Scheduled page or in Settings. The administrator gets this result by giving the value `false` to `keepAwakeEnabled`.